**Seeing which life science tools are available**

To get a view of the available preclinical research tools, a user runs the start command after installation:

```bash
/start
```

That command comes second in getting started. Before it, the user runs the install command, which names Anthropic's GitHub repository followed by the plugin name:

```bash
/install anthropics/knowledge-work-plugins bio-research
```

Here `bio-research` refers to Anthropic's Bio-Research plugin for life science researchers.